**Q: We just shipped MCP Apps support in our client, but the MCP Extension Support Matrix doesn't show it. Does it get picked up automatically at some point?**

You add it yourself. The community maintains the Extension Support Matrix, the list of which Model Context Protocol (MCP) clients implement which official extensions, and the way to record your support is to submit a pull request that updates it. Pull requests go to github.com/modelcontextprotocol/modelcontextprotocol/pulls. This is the last of the four steps for adding extension support to a client, following the specification review, the capability declaration and the implementation of the protocol requirements. A pull request is also the route for correcting an inaccurate entry.